The same Claude response can yield two different first-output times. Take a reply that opens with a tool call and produces text only later. In a streaming chat, the clock stops when the tool call appears. In a voice application it keeps running until text arrives, since a tool call gives the listener no speech. This is the voice exception to time to first output (TTFT), the latency metric that otherwise accepts either text or a tool call following any thinking.